**One model with extra time, the rest without**

Consider a company on Claude Platform that plans to offer zero data retention (ZDR) to its customers on several covered models and holds a later date from Anthropic for one of them. That date moves the deadline for that single model only. For the other covered models, the work must be finished ahead of any ZDR offer. Accepting the Platform Zero Data Retention terms might still be required earlier than the date. The work in question is the end-customer eligibility check.